**Q: I have a window handle and a Zoom Video SDK user object in my Windows C++ app. How do I get the SDK to draw that person's video, and how do I stop it later?**

Use the Canvas API, as shown in the Zoom plugin for Claude in Anthropic's knowledge-work-plugins repository. Calling `GetVideoCanvas()` on the `IZoomVideoSDKUser` gives you an `IZoomVideoSDKCanvas*`. Its `subscribeWithView` method takes your window handle, an aspect option and a resolution, and the SDK then renders directly to that window. The return value is a `ZoomVideoSDKErrors`, equal to `ZoomVideoSDKErrors_Success` when the call works. Passing the same handle to `unSubscribeWithView` ends rendering.

```cpp
IZoomVideoSDKCanvas* canvas = user->GetVideoCanvas();

ZoomVideoSDKErrors err = canvas->subscribeWithView(
    hwnd,
    ZoomVideoSDKVideoAspect_PanAndScan,
    ZoomVideoSDKResolution_Auto
);

if (err == ZoomVideoSDKErrors_Success) {
    // SDK is now rendering to your window
}

// To stop
canvas->unSubscribeWithView(hwnd);
```